Renata coordinates a twelve-person translation bureau that shares a Claude Team plan. Two of her translators compare screens one afternoon and notice that one of them can invite a new colleague while the other cannot, although both belong to the same organization. They suspect a bug.

The difference comes from roles. In a Claude Team or Enterprise plan account, a person's role dictates what that person can see and do. The four built-in roles are User, Admin, Owner and Primary Owner, and each is provisioned with its own set of permissions. Inviting new members, for instance, is open to Admins, Owners and the Primary Owner but not to Users. If Renata wants the second translator to send invitations, an Owner or the Primary Owner has to modify that translator's role, since only those two roles can change roles.